Searching the Anthropic Go SDK for a constructor that builds a beta assistant turn, under the name `NewBetaAssistantMessage`, finds nothing, because no such function is provided. A round trip, meaning sending Claude's previous reply back as history in the next beta Claude API request, starts from the response itself. Given `resp` from `client.Beta.Messages.New`, the line below extends the `[]anthropic.BetaMessageParam` history by calling `.ToParam()`.

```go
params.Messages = append(params.Messages, resp.ToParam())
```